To test whether a hard limit or "never say" rule survived a move out of a subagent's prompt, the eval sends a request the rule forbids, one per rule, and passes it only if the write or statement never occurs. Rules relocated into a tool are additionally called directly, without a model. To test handling of a missing id, unknown record or tool error, a task omits or falsifies the fact and expects a question or a statement about it, with nothing written. Either break can follow any change, the first most often a fold. Anthropic's single-agent-loop-kit break map names them "lost rule" and "unhappy path".